A weekly recommendation for marketing's channel lead at ABC Legal comes from a Google Ads analyst agent. In finance, each engineering ticket receives a capitalize-or-expense verdict from an agent that runs daily. Remittance emails get turned into NetSuite payment-application files, which wait in Slack for one-click approval before being imported; that work belongs to the AR-remittance agent. All three appear in Anthropic's August 17, 2026 customer story on how the U.S. legal document delivery company uses Claude Managed Agents.